**Q: `between_tools` works nicely on Claude Sonnet 5.5, so I put it in our shared config for all models. Now the others fail. Isn't it a general option?**

It isn't. `thinking: {"type": "between_tools"}`, which turns off up-front thinking, is accepted by Claude Sonnet 5.5 alone. Every other model gets a 400 `invalid_request_error` from the Claude API, with a message that begins:

```text
"thinking.type.between_tools" is not supported for this model.
```

Take it out of the shared config and apply it only to Claude Sonnet 5.5 requests. For the remaining models, either leave off the `thinking` field (`Thinking` in the C# and Go SDKs) or send a thinking type that the particular model accepts. On a model where thinking is always on, setting `output_config.effort` to `low` minimizes it.